A marketing technologist maintains her company's brand rules for Claude as dated folder copies named "final", "final2" and "final-march". She is nervous about each edit, because a bad change could spoil every presentation and she could not say which copy last worked.

Custom skills, the expertise packages that an organization creates to teach Claude its own standards and workflows, support versioning. According to the Claude Cookbook notebook "Building custom Skills for Claude" (October 15, 2025), versions maintain a history of changes and enable rollback. She can upload the rules once as a skill and record each later change as a new version of it. The notebook's Python helpers report the current version as `latest_version_id`, and its requests name a version beside the skill ID:

```python
{"type": "custom", "skill_id": brand_skill_id, "version": "latest"}
```